**Memo to a new teammate: growing a hillclimb variant record**

You asked how much to fill in for each round of our Claude skill eval. Our reports use the `hillclimb/v2` schema, where each round is a `Variant` in `state.json` and the renderer hides whatever is absent. You can start with `{ "id": "v1" }`, because nothing else is required.

Add context next. `label` and `description` are free strings. `target` says which part changed and accepts `"system_prompt"`, `"skill"`, `"tools"` or `"code"`. `change_rationale` is markdown that readers see above the diffs.

```json
{
  "id": "v2",
  "target": "skill",
  "change_rationale": "Moved the **output format** rules to the top.",
  "diffs": {
    "incremental": [{ "rel_path": "skill.txt", "unified_diff": "..." }],
    "cumulative":  [{ "rel_path": "skill.txt", "unified_diff": "..." }]
  }
}
```

Keep the two diff lists straight. `incremental` comes from `change.patch` and shows this round against the one before it. `cumulative` is recomputed from snapshots and shows this round against the baseline.

Three more fields tell readers how far to trust a round:

- `model` holds the distinct `row.model` values, as one string or an array. More than one value produces a "mixed" chip.
- `suspicious` takes `{ note: string }` and yields a WARNING badge with a tooltip.
- `errors` has `total`, a `by_class` map from class to count, and `truncated`. It covers failed attempts logged in `errors.jsonl` and rows with `status:truncated`. The report shows them as "WARNING N not scored" and always leaves them out of the means.